A hotel lobby kiosk answers guest questions with Claude. Nobody stands at a kiosk for ten minutes, so the developer has been running each call in a thread and abandoning it with a stopwatch.

The Anthropic Python SDK's `timeout` option replaces that workaround. It takes either a float, counted in seconds, or an `httpx2.Timeout` object for finer control with separate read, write and connect values. Without it, non-streaming requests get 10 minutes.

```python
import httpx2
from anthropic import Anthropic

# 20 seconds for every request
client = Anthropic(timeout=20.0)

# Finer control
client = Anthropic(
    timeout=httpx2.Timeout(60.0, read=5.0, write=10.0, connect=2.0),
)

# One request only
client.with_options(timeout=5.0).messages.create(
    max_tokens=1024,
    messages=[{"role": "user", "content": "When is checkout?"}],
    model="claude-opus-5-6",
)
```

A value on the constructor becomes the client's default, and `with_options(timeout=5.0)` overrides it for that single call. When time runs out, the SDK raises `APITimeoutError`.